Which Haiku model could a developer ask to analyze a photo or a screenshot after late February 2025? Anthropic extended image analysis to one on February 24, 2025, by adding vision support to it. The model that gained this ability to work with images on the Claude Platform was Claude Haiku 3.5.